**Announcement to members: what changes after our Claude Enterprise key goes live**

Our Claude Enterprise organization is adopting a customer-managed encryption key (CMEK), so our own key will encrypt covered data. Here is what you will notice.

**Artifacts.** Our key encrypts artifact content in conversations and in the **Artifacts** tab: Claude Design, Claude Slides, Claude Docs, Claude Data, Claude Motion, Claude Sheets, Claude Whiteboards, and design systems (beta). You can share artifacts with colleagues in our organization, but public sharing is unavailable. Data from the retired standalone Claude Design app at claude.ai/design might not be under our key.

**Ratings and Slack.** Thumbs up and thumbs down are off, so you can't rate responses. Claude in Slack declines requests, and an admin turning the product on doesn't change that.

**Coding.** New Claude Code on the web sessions can't be started, even if an owner enables the product. Code Review doesn't run on pull requests. Claude Code Desktop starts out off; an owner can enable it for local sessions on the Claude Code page under **Organization settings** in claude.ai.

**Your computer.** The Computer access setting is off, and nobody can switch it on. It is the setting through which Claude uses your computer during web chats, mobile app chats, and cloud runs of scheduled tasks. It doesn't govern Claude Desktop chats on that computer. Browser use through Claude in Chrome has a separate setting, found under **Organization settings**.

Other features may also be off or changed, because Anthropic's list of affected features is not exhaustive. Beta and research preview features might not be covered by CMEK and can break. We are reviewing the list with each team before setup, so tell us which features you rely on.